Pushing to a remote not named `origin` is auto-allowed in Claude Code's `/commit-push-pr` when that remote is the repository's configured push remote, meaning `remote.pushDefault` or the only remote if just one exists. Entering a git worktree that sits outside `.claude/worktrees/` in the project, on the other hand, triggers a confirmation request from `EnterWorktree`. Both git-related behaviors arrived together in Claude Code 2.1.206.